While building a Model Context Protocol (MCP) client for a desktop note-taking app, Leila notices that some servers open their stream with an event that carries an identifier but no content. Her parser logs it as malformed, and her handler tries to read JSON from nothing.

The event is valid. SEP-1699, created on 2025-10-22 for the Streamable HTTP transport, has servers begin a server-sent events (SSE) stream with an `id` and an empty `data` string, and it notes that the SSE standard explicitly permits empty `data`. The right client handling has two parts: record the `id` for use as `Last-Event-ID`, and otherwise ignore the event, which means not calling the event handler callback. Leila changes her parser accordingly. SEP-1699 is a Final historical record, and the current MCP specification is authoritative.